A new redirect URI under the same proven domain as the homepage, or as a redirect URI that's already registered, starts no review of a live Sign in with Claude app (beta). A redirect URI is where the browser returns after sign-in, and a proven domain is one verified with a DNS TXT record. The new URI and the homepage must both be on a proven domain.